**A fresh cached skill listing says nothing about integrity**

A host application that caches an MCP server's list of Agent Skills cannot treat a fresh cache as evidence about the skill files themselves. Content remains subject to the integrity and verification rules of the Skills Extension proposal SEP-2640 (2026-04-23, a Final historical record). What the server provides for caching, from Model Context Protocol version 2026-07-28 onward, is a hint about freshness and a marker of cache scope on the `skills/list` result. These behave as SEP-2549 defines them for `tools/list` and `resources/list`, and they are named `ttlMs` and `cacheScope`.